Priya runs a small engineering consultancy whose web apps all live on Vercel. She wants Anthropic's managed agents to execute their tools on infrastructure her team controls, and she would prefer not to leave a host process polling for work all day.

Anthropic's claude-quickstarts repository has a demo for this at `managed-agents/self-hosted-sandboxes/vercel/`. It belongs to the self-hosted sandboxes demos, in which a self-hosted environment (`config: {type: self_hosted}`) acts as a work queue instead of a sandbox template. The Vercel variant runs managed-agent sessions in Vercel Sandboxes, with one Sandbox per session, and a webhook from Anthropic is what starts the work. When Anthropic sends the `session.status_run_started` event, a Vercel Function claims the queued sessions and starts a Sandbox for each one. Priya's team deploys the demo's `vercel/` directory with `vercel deploy --prod` and registers its webhook URL in the Console.